**Q: Reading my logs for Claude Opus 5.5 on the Claude API, I see tool calls named `key` and `left_click_drag`. I only declared `computer_toolset_20260801`. Where did these tools come from?**

They came from that one declaration. The computer use toolset bundles 17 member tools, one for each action, and Claude calls a member by putting its name in the `name` field of a `tool_use` block. The block also carries `"toolset_name": "computer"`, which identifies it as a computer action. Inside `input` you'll find only the parameters belonging to that member; an `action` field doesn't exist in this toolset.

```json
{
  "type": "tool_use",
  "id": "toolu_01Sb4g7TkY9wLu3pX6zM8eQc",
  "name": "key",
  "toolset_name": "computer",
  "input": { "text": "Tab", "repeat": 4 }
}
```

Your application runs each call in an environment that you control.